Supported models for workflow runs, the executions of agent-written multi-agent programs in Claude Managed Agents (beta), fall into five families:

- Fable: `claude-fable-5-2`, `claude-fable-5-1`, `claude-fable-5`
- Mythos: `claude-mythos-5-2`, `claude-mythos-5-1`, `claude-mythos-5`, `claude-mythos-preview`
- Opus: `claude-opus-5-6`, `claude-opus-5-5`, `claude-opus-5`, `claude-opus-4-8`, `claude-opus-4-7`, `claude-opus-4-6`, `claude-opus-4-5-20251101`
- Sonnet: `claude-sonnet-5-6`, `claude-sonnet-5-5`, `claude-sonnet-5`, `claude-sonnet-4-6`
- Haiku: `claude-haiku-5-5`, `claude-haiku-4-5-20251001`

The list contains twenty model IDs in total.